A platform engineer is writing a nightly cleanup job. His plan is to remove every add-on in the company's claude.ai setup that his deployment scripts don't recognize, including a few left by a colleague who quit last spring.

The call he would use is the Claude API's Delete Plugin endpoint:

```
DELETE /v1/organizations/plugins/{plugin_id}
```

It permanently deletes a Plugin and every version it holds, exactly as when an administrator deletes it in claude.ai. The Plugin may belong to the organization or to a member, including a member who has since left, so the former colleague's Plugins can be removed this way.

His rule for choosing what to delete is the problem. Anthropic's documentation warns not to delete a Plugin only because your pipeline did not create it: a member or an administrator might have added it in claude.ai. Since deletion is permanent, an unrecognized Plugin is not sufficient grounds for removal.